Explicit cache breakpoints are the way to use prompt caching on the `bedrock-runtime` endpoint of Amazon Bedrock. The alternative, automatic prompt caching, is requested with a `cache_control` field at the top level of the request, and `bedrock-runtime` answers that with a 400. The rule covers Claude Fable 5.2 and Claude Mythos 5.2, which Bedrock serves only on this endpoint, so their requests should use explicit breakpoints and omit the top-level field.